**Q: Where should my Claude Code plugin keep a data file so that it's still there after the plugin updates?**

Use `${CLAUDE_PLUGIN_DATA}`. The plugin-dev toolkit's reference on MCP (Model Context Protocol) server types describes it as one folder per plugin, shared by all projects, and says that it survives plugin updates. `${CLAUDE_PLUGIN_ROOT}` does not survive updates, so data should not be stored there.

The reference's local database example splits the two this way, loading the script from the root and keeping the database in the data folder:

```json
{
  "local-db": {
    "command": "node",
    "args": ["${CLAUDE_PLUGIN_ROOT}/servers/local-db.js", "--db-path", "${CLAUDE_PLUGIN_DATA}/data.db"]
  }
}
```

Keep in mind that the folder is per plugin, so different projects share the same one.